A contractor already has Python code that loads text chunks into the vector store from the Claude Academy course "Claude with Amazon Bedrock". She wants to add exact keyword matching and worries that a second search system will mean learning an entirely different interface.

The course's `BM25Index` class, which performs lexical (exact keyword) search with the BM25 algorithm, keeps an API similar to that vector store. It offers `add_document()` and `search()` methods:

```python
store = BM25Index()

for chunk in chunks:
    store.add_document({"content": chunk})

results = store.search("What happened with INC-2023-Q4-011?", 3)
```

This consistency makes it easy to use the lexical and semantic systems together in a RAG (retrieval-augmented generation) pipeline. Her next step is to run each question through both systems and merge their results into a hybrid search.